**What has to be in place before Anthropic's sample Security posture detection rules are useful?**

*New hire on the security side here. I was handed these rules and told to "turn them on." Is there a switch somewhere?*

You implement them yourself in your security information and event management (SIEM) system. The rules alert on changes in your organization's Security posture, and their input is the activities that the Claude Compliance API Activity Feed records. Two things are assumed. The Compliance API is enabled for your organization, and your SIEM already stores those Security posture activities. Each sample rule has two parts: a plain description of what to alert on, and a query. The queries are written in no particular query language, so expect to translate each one into the syntax that your SIEM uses.